**Briefing: the results Anthropic reports for Base44**

*Subject.* Base44, an AI-powered app builder for non-technical users. All figures below come from Anthropic's Base44 customer case study.

*Users.* Base44 grew to more than 2 million users globally in under six months, with Claude serving as its "creative center," the term the case study uses for the model handling planning and user interface (UI) work.

*Growth rate.* The user base expanded sevenfold in one quarter, from June to September 2025. More than 1,000 new paying subscribers were joining daily.

*Market share.* Within four months, from June to October 2025, Base44 captured more than 10% of the AI-powered app builder market. This window is one month longer than the one used for the sevenfold growth figure, so the two numbers describe overlapping but different periods.

*Speed for builders.* Claude's "first draft" capability cut the time from idea to working app from multi-day development cycles to same-day deployment. The case study summarizes the change as a shift from weeks to hours, and it notes that entrepreneurs test ideas the same afternoon they conceive them.

*Capacity for the company.* Base44's team was very small. The case study says that Claude enabled it to build and maintain a much broader range of functionality, covering features, fixes and iterations, than would otherwise have been feasible at that stage.